A sales-operations team runs agents on self-hosted Claude Managed Agents that update records through MCP servers. To test a backup, a developer has loaded it into a second database, `<database>_restored`. She wants more confidence and proposes pointing a spare server at the copy to click around.

Don't start a server on that second database. It would pick up the turns that were unfinished when the backup was taken and run them again, calling your inference provider and your MCP servers. For this team, that could mean repeated tool calls against its sales records. If the deployment uses the Files API, the spare server could also delete your stored files.

The test doesn't require a server at all. A backup passes when it loads with no error, and the remaining step is to delete the second database.